**Which token gets decoded when several are available**

Inside a Claude Code session in a self-hosted environment (public beta on Team and Enterprise plans), the session token already sits in `CLAUDE_CODE_SESSION_ACCESS_TOKEN`, so a wrapper script can decode it with no argument. A token passed on the command line takes priority over that variable, while one piped through stdin ranks last. Argument, then environment variable, then stdin is the lookup sequence of `self-hosted-runner decode-token`.

```bash
# No argument: reads CLAUDE_CODE_SESSION_ACCESS_TOKEN
"$CLAUDE_RUNNER_CLAUDE_BIN" self-hosted-runner decode-token
```